The default `scheduler.max_concurrent_turns` on a self-hosted Claude Managed Agents server allows for two kinds of work side by side. Each server can run up to 128 agents belonging to dynamic workflows, the beta feature in which an agent's script starts many agents in a background run. It also has its 128 other turns. The workflow agents are added on top of those other turns and do not replace them.